Environment-based setup and manual setup can be mixed in a single Anthropic Java SDK client. An application might take its base URL from the `ANTHROPIC_BASE_URL` environment variable or the `anthropic.baseUrl` system property, while passing the Claude API key in code:

```java
AnthropicClient client = AnthropicOkHttpClient.builder()
    .fromEnv()
    .apiKey("my-anthropic-api-key")
    .build();
```

The step that makes the combination possible is calling `.fromEnv()` on the builder returned by `AnthropicOkHttpClient.builder()`.